**Decision guide: what changes when a connection is missing in regulatory-legal**

The regulatory-legal plugin in Anthropic's claude-for-legal repository keeps running without certain connections, but its behavior changes. These cases show what to expect.

**If a legal research tool is connected,** citations retrieved through it are tagged with their source and can be traced back. Citations from the model's knowledge or from web search still get `[verify]` or `[verify-pinpoint]`, and these should be checked against a primary source before anyone relies on them. This tiering is meant to direct verification time to the cites that need it.

**If no research tool is connected,** the plugin works, but every cite is tagged `[verify]`. The reviewer note above each deliverable also records that sources weren't verified. Because the citation guardrails depend on this connection, the plugin's README advises making it first.

**If a Slack MCP server is in the environment,** the requirement for owner notifications is met. These notifications are gap assignments, due-date reminders and alerts about NPRMs, or notices of proposed rulemaking.

**If there is no Slack MCP server,** notifications won't post, and the skills flag ungated items in the status report instead. The two trackers continue to function:

- `/regulatory-legal:gaps` shows the gaps that have been flagged and are still open.
- `/regulatory-legal:comments` reviews open NPRM comment periods, keeps a log of decisions and tracks deadlines.

Both are built on gap-surfacer, a reference skill that the two commands load and that contains the shared gap- and comment-tracker framework.